# Briefing: security before deploying the road trip planner quickstart

The road trip planner (`managed-agents/roadtrip-planner` in the anthropics/claude-quickstarts repository) is a Next.js chat built on a Claude Managed Agents session, a server-side conversation that Anthropic runs. It has no user accounts. Its cookie ties one browser to one session and does nothing more, so the README says to run the app on localhost. Three protections ship with it, and the README asks anyone who forks the project to keep all three. Two of them guard incoming requests, and the third validates the requested model.

**Session ownership.** The cookie value arrives from the browser and ends up as an API path parameter, while the server's Anthropic credentials can see every session in the workspace. For that reason `ownedSession()` in `src/lib/client.ts` accepts an ID only when it resolves, was created on this quickstart's planner agent, and is still live. Any other ID gets a 403 from the stream, chat and interrupt routes. `/api/session` reacts differently: it starts a new trip rather than handing back someone else's events. The README advises keeping the function in the path of anything that takes a session ID from a client.

**Request origin.** Another page open in the same browser can POST to `localhost:3000` with no preflight, and a DNS rebinding page can make itself same-origin with the app. Either could create sessions on the developer's Anthropic credentials. `src/proxy.ts` refuses an `/api/*` request when its `Host` is neither loopback nor listed in `ALLOWED_HOSTS`, when its `Origin` does not match `Host`, or when the browser marks it `Sec-Fetch-Site: cross-site`. An app served from a public hostname needs that hostname in `ALLOWED_HOSTS`.

None of this amounts to a login. Real authentication belongs in front of all four routes before the app is exposed beyond the local machine.